**How to plan another year on Claude Fable 5**

A team that runs Claude Fable 5 in production and is deciding whether to stay on it can settle cost, naming and timing with three Claude Platform documentation pages.

1. **Work out the cost on the Pricing page.** It carries the complete price list for Claude models, with batch discounts and prompt caching rates included. Claude Fable 5 costs $10 per million input tokens (MTok) and $50 per million output tokens. A 5-minute cache write is $12.50 / MTok, a 1-hour cache write is $20 / MTok, and a cache read on this model is $1 / MTok. The Batch API takes 50% off input and output. Claude Fable 5.2 lists at $8 / $40. Cache read rates vary from model to model, so look up each candidate separately.

2. **Check the identifier on "Model IDs and versioning."** This page explains how model IDs, aliases and pinned snapshots work. Read it before deciding how your configuration should name the model. The ID is `claude-fable-5` on the Claude API, `anthropic.claude-fable-5` on Amazon Bedrock, and `global.anthropic.claude-fable-5` on Amazon Bedrock (bedrock-runtime).

3. **Set the schedule from "Model deprecations."** Each Claude model's lifecycle status is listed there, together with its retirement commitment. Claude Fable 5 is Active (legacy), with retirement not sooner than June 9, 2027. That is an earliest possible date, so treat it as a floor when you schedule a move to Claude Fable 5.2.